A private equity analyst opens a target company's data room and finds files with unhelpful names. Before reading them in full, he wants to know what kind of document each one is, what it covers in brief, and whether parts have been blacked out.

The Intralinks DealCentre AI MCP server, which connects Claude to deals on Intralinks' DealCentre AI dealmaking platform, can pull AI-generated document insights. Its Claude marketplace listing gives four examples: classification, summaries, keywords and redaction detection. Classification speaks to the type of document, summaries and keywords to its content, and redaction detection to the blacked-out passages. The server's tool list includes `get_document_insights`. The analyst can ask Claude for these insights without switching to the DealCentre web app.